**Our execs think people will pick up AI tools on their own once licenses are handed out. Would the people who rolled out Claude at Cyera agree?**

Joe Tustin, Cyera's Principal Technologist for Applied AI, advised the opposite. He said to really make sure leaders understand that learning these tools requires time. That time has only two possible origins in his framing: it "is either going to come from the work bucket or the personal bucket." Because Cyera wants its people to be really proficient at using AI, Tustin said, it has to invest in enablement. For its Claude rollout, Cyera's enablement included about 20 department-specific sessions and office hours twice a week, according to VP of AI Steve Klementowski.